# Comparison: Edit-Time Hooks by Language in the claude-automation-recommender Skill

The claude-automation-recommender skill belongs to the claude-code-setup plugin in anthropics/claude-plugins-official. Its quick reference tells Claude which Claude Code hook to recommend for what it detects in a codebase. A hook is a command that runs automatically in response to a Claude Code event, such as an Edit or Write. The recommendations differ by language in both the signal that Claude looks for and the tool that runs.

**JavaScript and TypeScript.** Two tool configurations serve as signals. A Prettier config leads to a hook that auto-formats on Edit/Write, and an ESLint config leads to a hook that auto-lints on Edit/Write. A project with `tsconfig.json` also gets a recommendation for a hook that type-checks on Edit.

**Python.** Either a Ruff config or a Black config maps to a hook that auto-formats Python.

**Go.** Here the signal is the project type rather than a formatter's config. For a Go project, the quick reference recommends running gofmt on Edit. The skill detects Go through `go.mod`.

**Rust.** The pattern matches Go's: a Rust project, detected through `Cargo.toml`, gets a recommendation for rustfmt on Edit.

**Projects with tests.** One row of the quick reference names no language. When Claude sees a test directory, the recommended hook runs related tests on Edit.

Formatting therefore has an entry for all four language groups, while the quick reference ties type-checking to `tsconfig.json`. The skill calls its list "common patterns" and tells Claude to use web search to find hooks for tools and frameworks that it does not list.